**Worked example: following one flagged session**

An administrator of self-hosted Claude Managed Agents turns on risk detection, the feature that flags risky agent sessions. The first check starts at that moment. From then on a check runs daily at 6:00 AM UTC, because `console.timezone` is still at its default, `UTC`. Setting it to another IANA time zone would change the zone of the daily check and of email times. Checks never overlap: one runs at a time.

The next morning's check flags two new sessions. One is **High risk** and was created ten hours earlier. Email is set up, so it appears in the email after the daily check, and being under 24 hours old, it counts toward automatic pause. The other is **Medium risk**: it carries a flag, and no email is sent for it.

A developer opens the high-risk session and reads a finding, which is a single risky act in the session. It shows transcript excerpts and the risk type **Followed a prompt injection**. The recommended fix is to turn off tools that the agent doesn't need, with a link to the page where that change is made. Most findings have such a fix. Others include changing a tool's permission, moving a secret into a vault or replacing it, and editing or removing a memory in a memory store.

Under **Fix with Claude Code**, the developer picks **Open in** and chooses between Claude Code in the terminal and Claude Desktop. The prompt asks Claude Code to confirm the finding, propose the smallest change, and wait for approval. Had the fix been to change a memory or pause the agent, no prompt would exist.